**Allowing Claude in one Slack guest channel only**

An admin who wants Claude to reply in a single Slack channel with guests, leaving the rest alone, has to pick the scope carefully. A value chosen on a workspace's page or on the **Slack** page extends to all guest channels that page covers. For the narrow change, the admin visits `claude.ai/admin-settings/claude-tag`, finds **Claude's access**, opens **Channels**, and selects that specific channel. Its **Advanced** tab holds the Claude Tag setting to adjust: **How should Claude work in channels with guests**.